Half-written JSON at the start of a Claude API stream can be left over from a model that refused midway. It sits before the `fallback` block, and the block to read is the final `text` block. The backup model keeps your format unless its entry removes it: by giving an `output_config` without `format` under `server-side-fallback-2026-06-01`, or by nulling `format` or `output_config` under `server-side-fallback-2026-07-01`. Having a schema can also mean no fallback happens. That is how structured outputs behave with the beta `fallbacks` field.